Firm AI Search is part of the Litera connector for Claude and is powered by Litera Foundation. It answers questions asked in plain language about clients, matters, people, packets, and content across the firm. Results arrive in a table that the user can review. Using Firm AI Search requires the matching Litera Foundation product.